**An agent task that outlasts its access token**

A Linked billing customer's access token lives 1 hour at most, and a sandboxed agent may work for longer than that. The agent can keep running: once your back end finishes a refresh, it immediately overwrites the stored token, and the Anthropic SDK switches to the new one without restarting. The very first token has to be there ahead of the agent's launch. All of these writes go to `credentials/customer.json` in the sandbox's configuration directory. Claude Platform OAuth, including Linked billing, is in beta.